Being signed in to claude.ai or the Claude Console doesn't share a session with the site an enrollment link opens, because that site keeps a separate one. An end customer following the link logs in with an Anthropic account, or makes one on the spot if they have none for either product. Members of several organizations then choose the one their user profile should link to. The site is Anthropic's Verification Portal, at `portal.anthropic.com`.